**Q: What are the steps of a basic agent loop on the Claude API?**

The simplest version has five steps:

1. Send a message to Claude with tools available.
2. Claude responds with either a final answer or a request to use a tool you defined.
3. Your code executes that tool.
4. You send the tool's result back to Claude.
5. Repeat as long as the stop reason is `tool_use`.

The stop reason is the `stop_reason` value on each response. A value of `end_turn` means Claude is done. Any other value besides `tool_use`, such as `max_tokens` or `refusal`, also ends the loop.